**Glossary: terms in Claude end-customer attribution**

**User profile.** A record of one end customer of a platform, gateway or API reseller, identified by a `uprof_` ID. A company gets a single profile, however many people work there.

**`client.user_profiles`.** The Python SDK accessor for profiles. It hangs directly off the client rather than under `client.beta.organization`, the Admin API's home, since profiles form an API of their own. Its `create` method (`client.userProfiles.create` in TypeScript) registers a customer and returns the profile.

**`name`.** An argument of the create call that can hold the company's name, such as `"Example Corp"`.

**`access_type`.** Set to `"passthrough"` when the customer buys API access from you. Omit it when the customer uses your product, and the default `application` applies.

**`reference_id`.** A key nested inside the create call's `external_user_details` argument, not a top-level argument: `external_user_details={"reference_id": "cust-123"}`.

**`user_profile_id`.** The argument of `client.messages.create` that receives the created profile's `id`. Creating a profile attributes nothing until this second call carries the ID. Over HTTP the ID is the `anthropic-user-profile-id` header, except on Amazon Bedrock, where it is a top-level `user_profile_id` body field, taken only by certain models and endpoints.

**`/v1/user_profiles`.** The HTTP endpoints behind the accessor. Amazon Bedrock, Vertex AI and Microsoft Foundry don't offer them. Profiles for traffic on those platforms are made in a Claude API organization, or, for Bedrock and Vertex AI, in an organization on Claude Platform on AWS.